Marisol leads a small backend team that runs Claude Code through Bedrock instead of signing in with a Claude account. She had heard of Claude Code's account email check and wanted to know whether it covered her setup, and whether it looked at the address in her git configuration.

Both questions were settled in Claude Code 2.1.334, released on December 1, 2026. That version extended the account email check so that it also refused your git email as a client's identity. It also made the check run when Claude Code is used with an API key, Bedrock or Google Cloud's Agent Platform, which includes Marisol's team.

Anyone who doesn't want the check can stop it by disabling the Privacy plugin. To see whether her install includes the change, Marisol runs:

```
claude --version
```